### `NotebookEdit` tool input (Python Agent SDK)

`NotebookEdit` is the Python Agent SDK tool that edits a cell in a Jupyter notebook. It takes `notebook_path`, the absolute path to the notebook, and `new_source`, the new source for the cell. Three more inputs are optional. `cell_id` is the ID of the cell to edit, `cell_type` is `"code"` or `"markdown"`, and `edit_mode` is `"replace"`, `"insert"` or `"delete"`.

```python
{
    "notebook_path": str,
    "cell_id": str | None,
    "new_source": str,
    "cell_type": "code" | "markdown" | None,
    "edit_mode": "replace" | "insert" | "delete" | None,
}
```